A freelance developer named Tomasz has created his Zoom app and now has several secret values on screen. He is unsure which ones his streaming server needs and where each one lives.

The quickstart for Zoom Realtime Media Streams (RTMS), part of the partner-built Zoom plugin for Claude, puts three values in a `.env` file:

```bash
# .env file
ZOOM_CLIENT_ID=your_client_id          # From App Credentials
ZOOM_CLIENT_SECRET=your_client_secret  # From App Credentials
ZOOM_SECRET_TOKEN=your_webhook_token   # From Feature → Webhook
```

Two of them, `ZOOM_CLIENT_ID` and `ZOOM_CLIENT_SECRET`, are copied from the app's App Credentials. The third, `ZOOM_SECRET_TOKEN`, is the webhook token, and Tomasz finds it somewhere else, under Feature → Webhook. The quickstart's RTMSManager example reads all three from `process.env` as `clientId`, `clientSecret` and `secretToken`, and it also uses the webhook token to answer Zoom's URL validation challenge.